One cluster, one Helm install and no wish to handle certificates: that describes the pottery supply shop whose developer is connecting Claude to a glaze-recipe database. For an MCP tunnel in Claude Enterprise, a four-item check settles the choice. Use your own certificates if any of these is true:

- The deployment can't be given a setup token or access to `api.anthropic.com`.
- The key of the certificate authority (CA) must stay out of the deployment.
- You deploy with `kubectl apply` or Kustomize.
- Several clusters need to share one CA.

None applies to the shop, so it uses a setup token. The setup component of the tunnel stack then creates and adds the CA, and it issues and renews the server certificate. The CA key sits in the deployment, and the developer still replaces the CA in time for its expiry.